**Where does the key go? Nowhere**

During code review at a travel agency, a junior developer asks where the secret belongs in the new script that calls Claude. He has drafted a helper that reads a key from a text file and passes it along, and he worries about committing that file by accident.

The helper is unnecessary. With Claude in Amazon Bedrock, the `AnthropicBedrockMantle` client in Anthropic's Python SDK finds AWS credentials by itself. That includes credentials from a sign-in through IAM Identity Center, AWS's service for signing in. No key goes in the code:

```python
from anthropic import AnthropicBedrockMantle

client = AnthropicBedrockMantle(aws_region="us-east-1")
```

He signs in from the terminal with `aws sso login`, then runs the script. Those credentials are short-lived, so he repeats the command when they expire. An Anthropic API key isn't needed either, since the call uses his AWS sign-in.